**Is `display_name` required when creating a custom skill? Length limit? Uniqueness?**

It is optional. When you create a custom skill for Claude Managed Agents (beta) through the Skills API and leave `display_name` out, the skill's display name is taken from the `name` field in its `SKILL.md`, the file that every custom skill directory contains.

If you set it yourself, the value can be up to 255 characters long. Uniqueness isn't required, so several skills in one workspace may share a display name. Agents reference a custom skill by the `skill_*` ID returned at creation.

The spelling depends on the SDK: Java and PHP use `displayName`, while C# and Go use `DisplayName`.